**Q: I'm new to building MCP servers in Python. Where do the error messages for my tools actually live?**

They live inside the tool itself. In version 2 of the MCP Python SDK, each tool is a Python function, and you write that tool's error messages within the function.

For a meeting-room server, the message about an unknown room ID sits in the body of the `book_room` function, right beside the check that detects the problem:

```python
if response.status_code == 404:  # no room has this ID
    raise ToolError(
        f"No room has the ID {room_id}. "
        "Call find_available_rooms to look up the room's ID."
    )
```

`ToolError` is the SDK's exception for reporting a tool failure, imported from `mcp.server.mcpserver.exceptions`. The text in its parentheses is the message that Claude receives.